If a scheduled task or a long process is supposed to run, leave your computer powered on and awake for the duration. If a colleague needs your result, send them the output file, since a link to the chat or project isn't the way to share it. Both habits apply to users who move from Claude Enterprise to Claude Desktop on a third-party provider, known as Claude Desktop on 3P, where sessions are local.